Claude for nonprofits has known fixes for two setup problems. If the discount link isn't working, apply nonprofit pricing once approved, signed in with the email address used for verification. Should that fail, clear the browser cache and try again in an incognito window, or contact support. If the Team plan option is greyed out, confirm that you are signed in to the correct account and have admin permissions.